Whether the owner personally must act is the one question that decides if an email reaches the top of a small business owner's triage. Claude checks a message against seven signals to answer it: changed payment details, legal or regulatory matters, a commitment the owner already promised, a hard deadline, an unhappy customer, money moving, and a decision nobody but the owner can make. Mail that passes this test lands in the bucket called "Needs you," as defined by the inbox-manager skill in Anthropic's Small Business plugin.